When a platform already has the ID of a particular eligibility list version and wants to read that single version, it places the ID in the request path as `{eligibility_list_id}`. The request succeeds only for platforms holding Anthropic's approval for this. In the Claude API's beta User Profiles area, the operation that does this is named Get Eligibility List:

```
GET /v1/user_profiles/eligibility_lists/{eligibility_list_id}
```